**What an MCP server must remember about webhook endpoints after a restart**

A no-expiry webhook subscription that a server has saved across restarts starts delivering again with no new `events/subscribe` call, so no fresh handshake ever happens for it. For that reason SEP-3415, the MCP Events extension created 2026-10-05, says such servers MUST store the verification status next to the subscription. The stored record exists only because verification succeeded in the first place. Apart from this case, verification results live in memory under a TTL, vanish on restart, and are rebuilt at the next subscribe. This soft state is the verification cache.